An estimated tax amount looks just as exact on a page as a real one, and a business owner who plans cash around it is being misled. For that reason, Anthropic's payroll-prep skill, which belongs to the Small Business plugin, forbids Claude from estimating employer taxes under its run sheet format. The only employer tax figure allowed on the sheet the owner approves is one that came from the payroll provider.